**Using a turn-scoped system message (beta) to prompt a status line from Claude Sonnet 5.5**

A turn-scoped system message, in beta, carries a one-turn reminder placed after the latest tool results. A harness sends one after counting several consecutive tool-calling steps, five for example, with no text or progress update for the user:

```text
The user hasn't heard from you in a while: say in a few words what you're doing, then continue.
```

At `high` effort, with a tool for messaging the user available, Claude Sonnet 5.5 then updates more often and its longest silences shorten, with no measurable change in task quality. Stop after two or three reminders if the turn remains quiet.